A solutions architect is comparing ways to run a language model for her company, and one line on her checklist asks whether the customer gets any say in where requests are processed.

With Claude in Microsoft Foundry hosted on Azure, the customer does. Customers can choose where inference is processed, inference being the step in which the model reads a request and produces its response. The choices include a US data zone, which Anthropic offers for teams with data residency requirements.

The US data zone belongs to the "hosted on Azure" way of running Claude in Foundry, alongside Azure authentication, billing and governance. An architect who wants it should select that option. The other way, "hosted on Anthropic", is meant for customers who need the full set of API features or a model not yet available on Azure.